A developer on a podcast-transcript search product has logged in, obtained an `org:admin` OAuth token and exported it as `ANTHROPIC_AUTH_TOKEN`. Her service account calls to the Anthropic Admin API are still refused, as though the token were never sent.

A look at her shell profile explains it: `ANTHROPIC_API_KEY` is exported there for everyday work. When both variables are set, the Anthropic SDK and the `ant` CLI use the API key. Service account endpoints reject API keys, so her requests fail despite a valid token sitting in the environment.

Clearing the key in that shell lets the bearer token take effect:

```bash
unset ANTHROPIC_API_KEY
```

The rule is general. Any shell that should authenticate with a bearer token, meaning a credential supplied through `ANTHROPIC_AUTH_TOKEN`, needs `ANTHROPIC_API_KEY` left unset.